**Q: Is Security posture data in the Compliance API open to every Claude customer?**

No. Three conditions must hold for the organization:

1. It is on Claude Enterprise.
2. Security posture, the claude.ai page that compares settings with Anthropic's recommended controls, is available to it.
3. Its parent organization has the Compliance API enabled.

Then the Activity Feed records attestation activities and the results endpoint returns results, which you read using a Compliance Access Key with the matching scope. An organization on another plan, or a Claude Console organization, gets no Security posture activities and a 404 from the endpoint. The endpoint also returns 404 while the page is turned off, and for some organizations even when every condition holds.